**Q: I log input tokens from the first event of each Claude stream, since I figured input size is fixed once the request is sent. Is that safe with web search turned on?**

No, that approach can undercount by a lot. When a Claude Messages API stream uses web search, the `input_tokens` value in the closing `message_delta` event can be far larger than the value in the opening `message_start` event.

Anthropic's `claude-opus-5-6` example, a New York City weather question that triggered one search, shows the gap. `message_start` reports `"input_tokens":2679`, and `message_delta` reports `"input_tokens":10682`, nearly four times as many. Output tokens differ too, going from 3 to 510. For logging usage on a streamed web search request, take the figures from the `usage` object in the final `message_delta` event.